Context from across the entire Slack channel, memory, and the user's standing instructions are the three inputs now used to decide whether Claude should respond to a Slack message. They replace an earlier approach in which every message was judged on its own. Anthropic announced this change on August 13, 2026, as a beta update to Claude Tag for Team and Enterprise accounts.